**How to add checkpoints without leaving auto mode in Claude Code**

Auto mode replaces most permission prompts with review by a classifier model. Several actions that you might expect to confirm go ahead silently, and each has its own control.

**Pushes and pull requests.** Claude pushes to the repository you're working in and opens a pull request matching your request with no prompt. The exception is anything on the classifier's blocked list, for example secrets or sensitive data leaving the repository, or a pull request aimed at another repository or organization. Add `permissions.ask` rules to be consulted before these commands. The rules match the command as written.

**Files elsewhere on disk.** By default, Claude reads files outside your working directories unprompted, with files on network paths as the exception. Set `permissions.blockReadsOutsideWorkingDirectories` to `true`, and Claude's file tools refuse such reads.

**Connector tools.** Marking a connector tool **Needs approval** doesn't guarantee a question in auto mode; Claude can use the tool anyway. For cloud sessions you start, open https://claude.ai/customize/connectors and set the tool to **Always ask**, if that choice is available.

**Limits that must last the whole session.** Typing "don't push" into the chat does work, but Claude Code doesn't save it as a rule. On every check the classifier finds the instruction again by reading the transcript, so context compaction can erase it by removing the message that contained it. A deny rule doesn't have that weakness, so write one for any limit you can't afford to lose.

| You want | Use |
| :- | :- |
| A prompt before a push or PR | `permissions.ask` rule |
| No file-tool reads outside working directories | `permissions.blockReadsOutsideWorkingDirectories` set to `true` |
| A question before a connector tool in your cloud sessions | **Always ask**, if available |
| A limit that survives compaction | Deny rule |